Arnab Bose, Chief Product Officer at Asana, rejected a common market assumption in a Q&A with Anthropic about Asana AI Teammates. The assumption holds that collaboration is a constraint on an agent's autonomy, and Bose said, "We think that's backwards." In Asana's experience, he said, autonomous agents struggle with the work tasks they are given because they lack the context to execute well, and not because the models aren't smart enough.